# Office hours: a team's `AGENTS.md` sits in Claude's `system` field

*Anyone on our project can edit the file. Is `system` acceptable?*
Not for new Claude API conversations, if your user would not expect Claude to trust the file. It belongs only in a `tool_result` block, first version included, and not in a system message (Claude follows that as your own instruction) or user message text. A file only you control may use a system message, and one the user expects Claude to follow may use a user message.

*Can our harness supply the read itself?*
Yes. After the next user message, append an `assistant` message holding a `tool_use` block for a declared file-reading tool, then directly a `user` message whose `tool_result` carries the matching `tool_use_id`. Leave both in place. Each later version gets a fresh pair with a new `id`.

*Why not clear `system` everywhere tonight?*
Replayed `thinking` blocks are checked against the conversation before them. Removing the file from `system` or the opening message invalidates all earlier thinking, which produced a 400 in `"error"` mode when observed on the Claude API on 2026-12-16.

*What can running conversations do?*
They can keep `system` and the opening message as last sent and append pairs. That preserves thinking produced since those last changed, though the old text still reads as an instruction. Or they can move the text and delete all earlier `thinking` and `redacted_thinking` blocks in one recorded strip between tool rounds. A secret, injected text or personal data you must delete has to come out regardless.

*Our `system` already changed once mid-conversation.*
Then the keep-and-append option also needs `prefix_mismatch_behavior: "drop_block"`, which drops invalid blocks without failing the request and works only with `adaptive` thinking.